**We run the Claude PowerPoint add-in against our own Bedrock setup, and I remember it pulling in icons. Where did that go?**

Your memory is right, but the feature is no longer there for your setup. Icon search in PowerPoint is not available in third-party platform deployments of Claude for M365, meaning deployments that point the add-in at the organization's own Vertex AI, Bedrock, Azure, or gateway endpoint. Earlier versions of the add-in did offer it in those deployments. Icon search works with a Claude account sign-in, where Claude's search words go through Anthropic's server at `pivot.claude.ai` to Microsoft's icon service.